After a refactor, the cURL scripts that a ferry operator uses to manage Claude in Slack all report that nothing exists at their addresses. The diff shows that someone trimmed the header list to the key and the version.

The Claude Tag API is a beta for Claude Enterprise organizations, and without its beta header every request returns `404`, as if the endpoint weren't there. cURL adds none of these headers for the caller, so each request sets them:

```
x-api-key: <your key>
anthropic-version: 2026-10-21
anthropic-beta: experimental-claude-tag-2026-10-21
```

A request with a JSON body also needs `content-type: application/json`. Restoring the `anthropic-beta` line removes this cause of the `404`s. The SDK and the `ant` CLI send `anthropic-version` and `anthropic-beta` on their own.